A heightened, complex set of compliance requirements applies to the technology built and shipped by the company profiled in the Claude case study "Scaling AI for over 12K employees." Those requirements come with being a globally regulated financial institution. Hundreds of millions of consumers and merchants use its digital payments network, one of the largest in the world. The company is PayPal.